**`PreCompact` hook event and its matchers**

`PreCompact` is the Claude Code hook event that runs before a compact operation, which summarizes the conversation. Its matcher value shows how compaction was triggered:

| Matcher | When it fires |
| :- | :- |
| `manual` | `/compact` |
| `auto` | Auto-compact when the conversation reaches the auto-compact window, and idle compaction |

Claude Code discards the `systemMessage` and `continue` fields returned by a `PreCompact` hook.